**Reading a reply that asks for `ls *.py`**

The string `ls *.py` can arrive from the Claude API as a request for the application to act on, rather than as text for the user. It sits at `input.command`, inside a content block that also has an `id`:

```json
{"type": "tool_use", "id": "toolu_01A09q90qw90lq917835lq9", "name": "bash", "input": {"command": "ls *.py"}}
```

The application executes that string in its bash session and returns what the command printed as a `tool_result`. The surrounding response has `stop_reason: "tool_use"`, and `"name": "bash"` shows that the call is to the bash tool.